A `server_tool_use` block in a Claude API response records a call to a server tool, meaning a tool that Claude runs internally. Such a block can appear with no result block, in the same response as a client `tool_use` block (a call that your code executes). In that situation the server tool call is still incomplete, and a later response delivers its result block.